**One client too many**

A newly started tunnel client sits waiting and keeps logging `relay authenticated`. That is how a client behaves when a Claude Enterprise MCP tunnel refuses it for being at its limit of tunnel clients. Confirm it by finding `relay reports this tunnel at capacity` in the log, then shut down an unneeded client and remain below the maximum. With Helm, the value to reduce before applying the change is `gateway.replicaCount`.